The appendix required by S&P Global's earnings-preview-single skill is a table documenting every claim in the report, numeric and non-numeric. Its columns are Ref #, Fact, Value and Source & Derivation. Each row has an `id="ref-N"` attribute, with sequential IDs such as `ref-1` and `ref-2`. Every number in the report body must be a clickable `<a href="#ref-N">` hyperlink that scrolls to its row, and a number without one makes the report incomplete. For a non-numeric fact, Value is left blank or reads "N/A".